Pass-through tests for `temperature`, `top_p` or `top_k` check that an argument given to a Claude API call ends up in the request. They break on the `anthropic` Python SDK 1.x, which removed those arguments, but they need not be deleted. Retargeting them at `stop_sequences`, `metadata`, `service_tier` or `max_tokens`, all still present in 1.x, preserves their value. Below, `sent` stands for the request body that the test captured.

```python
client.messages.create(..., max_tokens=256, stop_sequences=["END"])
assert sent["max_tokens"] == 256
assert sent["stop_sequences"] == ["END"]
```